Evidence, PR (professional responsibility), Civ Pro and Criminal are subjects where a state's rules can differ from the majority rule. When a student picks one of them and also sits in a jurisdiction with a state-specific component, Claude is to ask which rules the session should use: UBE/majority, state-specific, or a mix. That question accompanies three confirmations made at the start of any session, covering subject, question count, and MBE, essay or mixed format. This first step belongs to the session flow of bar-prep-questions, a law-student plugin skill in Anthropic's claude-for-legal repository.